Knowing which runs are open and which phase just began takes two dictionaries in a Python client for Claude Managed Agents (beta). One holds each workflow run (the execution of a program the agent wrote) from creation until it ends. The other stores phase names under a (run ID, phase ID) pair. A `workflow_run.phase_started` event names its phase by `workflow_run_phase_id`, which is not guaranteed to match an `id` in `phases`, so the ID itself serves as the default label.

```python
runs, labels = {}, {}

def track(event):
    if event.type == "workflow_run.created":
        runs[event.workflow_run_id] = event.name
        for phase in event.phases:
            labels[event.workflow_run_id, phase.id] = phase.name
    elif event.type == "workflow_run.phase_started":
        pid = event.workflow_run_phase_id
        print(labels.get((event.workflow_run_id, pid), pid))
    elif event.type == "workflow_run.status_ended":
        runs.pop(event.workflow_run_id, None)
        print(event.result.type)
```